Developers who want Claude Code to have code intelligence and analysis for Ruby projects can get it by connecting a language server, a tool that supplies features like definition lookup, completion and diagnostics. Shopify has an open-source implementation of such a server for Ruby. A plugin built on that implementation integrates the Ruby Language Server into Claude Code, and it appears in the Claude marketplace under the name Ruby LSP.